A department administrator gets two requests in one week. A manager wants staff to stick to centrally issued workflows for now, and an analyst asks whether he may add his own reusable instructions to Claude Desktop. Both questions concern skills, the instruction sets Claude loads when a task matches them.

In Claude for Government, one setting decides this: **Let members create skills**. It controls whether members can create or upload skills of their own. When administrators allow it, the analyst can click **Add** on the **Plugins > Skills** page and write or upload a skill. To give staff centrally issued workflows, the administrator uploads skills in the admin portal, and members receive them in a plugin.